HubSpot is an agentic customer platform that helps marketing, sales and customer service teams drive growth. Its customers number in the hundreds of thousands worldwide and range from startups to enterprise organizations. Anthropic features HubSpot in a Claude Platform customer case study titled "HubSpot reclaims time for creativity with Claude," which lists the company under the software industry, gives its size as large and places it in North America.